A Claude API stream that goes quiet mid-response, showing only an SSE `ping` about every 30 seconds or nothing at all for a short wait, may be paused for an advisor call. This occurs with the beta advisor tool, because the advisor model's separate inference does not stream while the executor model (the one writing the response) waits for guidance. To recognize the situation, look at the block that closed just before the silence: the pause begins at the `content_block_stop` of a `server_tool_use` block carrying `name: "advisor"`.